**`enabled_events` and its neighboring fields**

`enabled_events` is an array of strings naming the event types that a Claude API organization webhook endpoint (beta header `webhooks-2026-10-07`) receives. A create request must list at least one. `name` and `description` are optional strings for your own use. Anthropic sets `id`, which starts with `wep_`, as well as `created_at` and `updated_at`.

```json
{
  "enabled_events": [
    "external_storage.failed",
    "external_storage.recovered"
  ]
}
```